# Sorting out look-alike class names in the Anthropic Python SDK

Amazon Bedrock and Google Cloud each have two client classes in the Anthropic Python SDK, and the names within each pair are easy to confuse. This entry lists the mix-ups and their corrections.

**Mix-up: treating the two Bedrock classes as interchangeable.** They share one install command, `pip install "anthropic[bedrock]"`, but they target different endpoints. `AnthropicBedrockMantle` goes with the `bedrock-mantle` endpoint. `AnthropicBedrock` goes with the `InvokeModel` API on the `bedrock-runtime` endpoint. Check the endpoint first, then pick the class.

**Mix-up: using one Google Cloud class for both offerings.** The deciding question is who manages the offering.

| Offering | Class | Install command |
| --- | --- | --- |
| Claude Models on Google Cloud (Google managed) | `AnthropicVertex` | `pip install "anthropic[vertex]"` |
| Claude Models on Google Cloud (Anthropic managed) | `AnthropicGoogleCloud` | `pip install "anthropic[google_cloud]"` |

Unlike the Bedrock pair, these two need different extras. `AnthropicGoogleCloud` is in beta. Give it a workspace ID through the `workspace_id` constructor argument or the `ANTHROPIC_GOOGLE_CLOUD_WORKSPACE_ID` environment variable.

**Mix-up: assuming that the pip extra supplies the class.** The classes themselves ship in the base `anthropic` package. That holds for all six of them: `AnthropicVertex`, `AnthropicBedrockMantle`, `AnthropicBedrock`, `AnthropicAWS`, `AnthropicGoogleCloud` and `AnthropicFoundry`. An extra, the bracketed name in the install command, adds the dependencies that a class needs. Only `AnthropicFoundry`, the Microsoft Foundry client, has no extra dependencies.

```python
from anthropic import AnthropicBedrock, AnthropicBedrockMantle
from anthropic import AnthropicGoogleCloud, AnthropicVertex
```